In "Building AI agents for financial services," dated October 30, 2025, Anthropic advises teams to build observability and traceability into their agentic solutions from day one. The article gives two reasons of different weight. Teams will want these capabilities simply for troubleshooting, and they will definitely need them from a regulatory perspective. The advice appears in the article's discussion of regulatory complexity, where agents must document their actions for different audit requirements.